An animation studio uses Claude for render-pipeline scripting and is deciding which of its cloud environments to connect to its Anthropic organization. The infrastructure lead asks a plain question: once we run Anthropic's setup, what can Anthropic see?

The answer differs by cloud. Linking a cloud account in the Verification Portal includes a setup that grants Anthropic verification access:

- **AWS:** a role named `AnthropicVerification`. Its only permission is to read its own definition.
- **Google Cloud:** read-only access to the project's basic details and its IAM policy.
- **Microsoft Azure:** the Reader role on the subscription, which can view its resources and settings, and some data such as logs.

The studio can remove this access at any time by following **How to revoke** on the account's page, and the account stays linked. An AWS account or Google Cloud project can't be refreshed until the access is granted again.